**Does nesting depth affect whether Claude can compile a schema?**

*My schema goes order, then customer, then address, then region, with optional fields at every level. It's valid JSON Schema, but it's reported as too complex.*

Depth matters, especially in that combination. In Claude structured outputs, deeply nested objects with optional fields compound a schema's complexity, so a valid schema can still return `Schema is too complex for compilation.`

Flatten the structure where possible. For example, `region` could become a property of the customer object instead of sitting in its own object further down. On Claude 5.5 and earlier models, reduce optional parameters as well. If the issue persists with a valid schema, contact Claude support (https://support.claude.com/en/articles/9015913-how-to-get-support) and include your schema definition.